Offers, checkout and order status each have their own named tools in Razorpay's Claude marketplace listing for shopping with Indian merchants. Three tools deal with offers: `get_offers`, `apply_offer` and `remove_offer`. Four more deal with checkout and orders: `get_address`, `create_checkout`, `complete_checkout` and `get_order_status`. The listing that supplies this group of seven tools is called Shop by Razorpay.